Marta, a backend engineer at a language school, has a bot that already joins online classes on Zoom, and she needs one place in her C++ code that receives the sound and keeps the speech-to-text connection open for exactly as long as it is needed.

The Linux transcription bot guide in the Zoom plugin (partner-built/zoom-plugin in the GitHub repository anthropics/knowledge-work-plugins) handles this in Step 5. It defines a class, `TranscriptionAudioDelegate`, that inherits from `IZoomSDKAudioRawDataDelegate`, the Zoom Meeting SDK interface for raw audio callbacks. The constructor opens the connection to the transcription service and the destructor closes it, so the connection follows the lifetime of the object.

```cpp
class TranscriptionAudioDelegate : public IZoomSDKAudioRawDataDelegate {
private:
    AssemblyAIClient transcription_client;
public:
    TranscriptionAudioDelegate() {
        transcription_client.connect();
    }
    ~TranscriptionAudioDelegate() {
        transcription_client.disconnect();
    }
};
```

The full class in the guide also overrides the audio callbacks.